**Q: Our application spans several pages, and the Zoom co-browsing session drops each time the customer moves to the next one. A colleague said there's a setting for that. True?**

A: Your colleague is right. The Form Completion Assistant use case in the partner-built Zoom plugin lists "Multi-page forms lose session" as a common challenge of co-browsing, in which an agent guides a customer through a form live with the Zoom Cobrowse SDK. Its solution is session persistence across page navigation, switched on in the settings object:

```javascript
const settings = {
  multiTabSessionPersistence: {
    enable: true
  }
};
```

The setting's name is `multiTabSessionPersistence`, and you turn it on with `enable: true`. A page refresh during assistance is treated as a separate challenge, for which the guide recommends auto-reconnection.